**My browser agent has to fill in a settings form and then confirm that a chart drew properly. Same observation method for both?**

They call for different ones. For the form, a tree read through `read_page` is the better start. In the Claude API's browser use tool (`browser_toolset_20260801`), reading the accessibility tree of a typical page often costs fewer input tokens than a screenshot, and it hands Claude element references such as `ref_3` that it can act on straight away. Hence the general advice to read the tree before taking a screenshot. The chart check is the exception that the advice allows for: when rendering state, images, or visual layout matter, `screenshot` remains the right observation.